**Tool input fails to parse on some blocks since enabling Resumable Messages**

*My rule has always been to parse a `tool_use` block's JSON as soon as `content_block_stop` arrives. Does that rule still hold for Claude streams?*

It needs one extra check. When a streaming Messages API request enables Resumable Messages, which are in beta, a `content_block_stop` event can have `incomplete: true`. A block that ends this way isn't part of the final `content` of the Message.

Look at that flag before doing anything with the block. If it is `true`, don't parse the block's tool input. The same goes for thinking blocks: don't wait for the thinking signature of a block marked incomplete.